The back end of a museum audio-guide scripting tool catches every exception during customer signup, logs it, and carries on to the next line. One of those next lines sends the curator's browser off to approve paying for Claude usage from the museum's own account.

That pattern is wrong for Linked billing, the beta Claude Platform feature in which a customer approves an OAuth app once so that Claude API requests can be billed to the customer's Claude organization. The approval flow starts from a pushed authorization request, which comes before the browser redirect. If the pushed authorization request fails, the app should not redirect the browser.

The fix is a branch in the handler: redirect the curator to approve only when the pushed authorization request has succeeded, and stop at the error otherwise. Because Claude Platform OAuth is in beta, its endpoints, parameters, and behavior can change.